**Four inputs to collect, and the Keycloak fields that consume them**

A self-hosted Claude Managed Agents deployment signs workload authorization grants, and Keycloak can act as the authorization server that accepts them. The Keycloak administrator needs four pieces of information first: the deployment's issuer URL, its key set file, the MCP server's exact URL, and that server's scope names. Two environment conditions also apply. Keycloak must be served at an `https` URL with no redirect, and its clock must differ from the clocks on the deployment's servers by less than 30 seconds.

The two deployment inputs are used as follows.

| Input | Place in Keycloak | What to do |
| --- | --- | --- |
| Issuer URL | Identity provider | Add the deployment as a **JWT Authorization Grant** provider with this URL. |
| Issuer URL | Client ID | Choose an ID that is different from this URL. |
| Issuer URL | Each agent's user | Derive the grant's `sub` from it. |
| Key set | Identity provider | Turn off **Use JWKS URL** and paste the set into **Validating public key**. |
| Key set | Client, **Keys** tab | Import it as a **JSON Web Key Set**. |

The deployment's client also needs **Client authentication** on, **JWT Authorization Grant** as its only flow, the new provider allowed, and **Signed JWT** selected under **Credentials**.

To derive `sub`, replace `https` in the issuer URL with `wimse`, then append `/issuers/default/agent/` and the agent ID. A tenant ID that the operator supplies for the agent takes the place of `default`. On the user's **Identity provider links** tab, this value goes in **User ID**, and the plain agent ID goes in **Username**.